**Objects keep appearing in our bucket, but an older workspace has been writing there for a while. How can I tell that my new EFS workspace's storage change is active?**

From the objects alone, you can't. The usual check for Enterprise Frontier Safeguards (EFS, in beta) on Claude Models on Google Cloud (Anthropic managed) is to send test requests and watch for the first new object under `safeguards-data/slab/` in your organization's folder of the bucket. When another workspace already sends data to that bucket, new objects don't show that this change took effect.

In that situation, ask your Anthropic account team before you send real traffic to the new workspace. Meanwhile, limit it to test requests with no sensitive data.